An upgrade from the Claude Team plan to self-serve Claude Enterprise is paid by credit card. The upgrading organization doesn't get the signup choice of ACH bank transfer that brand-new self-serve Enterprise organizations have. After the upgrade is complete, it can move to ACH in Organization settings > Billing. Self-serve refers to the Enterprise plan that is purchased online without involving Anthropic's Sales team.